A tabletop-game campaign assistant remembers each group's characters between play nights. It worked on the first-party Claude API with the sandbox running on the developer's own servers. After he moved the project to AWS billing, the same setup is refused the moment a session is created.

The cause is a restriction in Claude Managed Agents on Claude Platform on AWS. The character notes live in a memory store, which a session attaches. On this platform, a session that runs on a self-hosted environment cannot attach memory stores, and one that includes a store is rejected at creation.

He has two ways to keep the memory. He can run those sessions on a cloud environment, where memory stores attach as usual on Claude Platform on AWS. Or he can stay on first-party Claude Managed Agents, where both cloud and self-hosted sessions can attach them.